**Q: Our Claude access goes through Google Cloud. I heard Managed Agents workflow runs are Claude API only. True?**

Not true. Workflow runs in Claude Managed Agents, which are executions of multi-agent programs that an agent writes, are supported on three platforms:

- Claude API
- Claude Platform on AWS
- Claude Models on Google Cloud (Anthropic managed)

For Google Cloud, the supported offering is the Anthropic managed one named above. The status is the same everywhere: the feature is in beta on each of the three platforms. Its beta header value is `managed-agents-2026-04-01`.